**Choosing a symptom bucket for a Zoom Meeting SDK issue**

The Zoom plugin, a partner-built Claude plugin, includes a Meeting SDK triage intake with six steps: SDK and platform, web Client View versus Component View, join versus start and role, exact inputs, symptom, and minimal repro plus logs. The fifth step asks the person triaging to pick one bucket out of four. The developer's wording usually matches one of the example phrases below.

**Pick signature/auth** when the report says "Invalid signature", "signature expired" or "invalid parameter".

**Pick web environment** when it mentions "Joining meeting timeout", "organization disabled access", "SharedArrayBuffer" or "gallery view".

**Pick UI/customization** when the developer wants to change what appears on screen: "hide meeting info", "hide passcode/invite URL" or "remove buttons".

**Pick media** when the complaint is "no audio/video", "screen share problems" or "performance/cpu".

Some placements are easy to guess wrong. The intake lists "gallery view" under web environment and not under UI/customization. It puts "invalid parameter" with the signature and auth errors, and it files "performance/cpu" with audio, video and screen sharing under media.

After the bucket is chosen, one step remains, which is gathering a minimal reproduction and logs.